**I'm new to the Anthropic Rust SDK. My requests authenticate even though I set no credential variables at all. What is it using?**

Most likely the active profile, provided that your code sets no credential on the builder and no `authorization`, `api-key` or `x-api-key` header. With `ANTHROPIC_API_KEY` and `ANTHROPIC_AUTH_TOKEN` unset, `build` searches in three steps. It starts with the profile named by `ANTHROPIC_PROFILE`, continues with a workload identity configured through environment variables, and ends with the active profile (`credentials::profiles::ConfigDir::active_profile`).

Because you set nothing for the first two steps, the search reaches the third and last one. The active profile is the one for which `ant auth login`, a command of Anthropic's command-line tool `ant`, saves a login by default.